One morning in autumn 2026, a payroll clerk on a Windows PC opened the Claude add-in in Excel and found her earlier conversations gone. The skills she had uploaded were missing too. She hadn't cleared anything, and she asked the help desk whether she had made a mistake.

Her symptoms matched a known issue. After the September and October 2026 Microsoft 365 updates on Windows, some users were missing their chat history and uploaded skills in the Claude add-in, one of the Claude for Microsoft 365 add-ins for Excel, PowerPoint, Word, and Outlook. The report concerned Windows and some users, and Anthropic was working with Microsoft to solve it. For the help desk, the useful checks were whether the machine ran Windows and whether it had received those updates. Anthropic also pointed users and their IT teams to guidance on what to do in the meantime.